`backendTools` is how the copilot-kit-ag-ui quickstart hands its four visual tools to the `@ag-ui/claude-managed-agents` adapter, which links Claude Managed Agents to AG-UI. The tools are a payoff timeline, a growth projection, a budget breakdown and a scenario comparison. The adapter registers them on each session, streams every call to the browser as `TOOL_CALL_*` events, and posts the handler's ack (acknowledgement) back so that the turn keeps flowing. In the browser, CopilotKit's `useRenderTool` mounts an interactive React component inline in the chat. This is the quickstart's generative UI.